`transparency_log_leaf_index` should accompany each Access Transparency event from any period in which your organization is enrolled and its transparency log (beta) exists. In such a period the event is appended to the log first, and the Compliance API Activity Feed serves it afterward, so an event without the index is not expected. If a fault stops the feed from obtaining the index, the event is held back. It is not lost, and it appears with its index after the fault is remediated.